**Does the MCP Inspector web load test run on the backend?**

I figured the MCP Inspector's backend fires the calls when I click Load test, so the latencies are pure server time. Correct?

No. A load test started in the web client runs in the browser. The connection being inspected lives in the tab, along with its transport, OAuth tokens, headers and negotiated era, so the calls originate there. Two costs end up in the latencies as a result: each call crosses the hop from browser to backend, and the page records each call in the monitoring sidebar. Close the monitoring sidebar when you want figures that measure the server rather than the page.